**No more pasting emails into the chat**

Before each client call, a sales rep copies three email threads, a calendar entry and some CRM notes into Claude to get a briefing. She repeats the copying for every call.

Connectors replace that routine. Found in Claude's + menu, a connector lets Claude read and act in an app that someone already uses, such as email, calendar, drive, chat or CRM. There is a directory of connectors to browse.

The rep turns a connector on once. After that, every conversation can search the app and quote from it, so she can simply ask, "What have I discussed with this client, and when do we meet next?" Writing back to the app is conditional: Claude does it only where she allows it. To have Claude record call notes in the CRM, she has to allow that.